**The `/token` response time limit for Claude connectors**

`/token` is the OAuth token endpoint, and Claude waits up to 10 seconds for its response when authorizing an MCP (Model Context Protocol) connector. If no response bytes arrive within that window, the flow fails with "Authorization with the MCP server failed," even when the server issues the token later. To diagnose this, check the end-to-end latency of the token handler together with any proxy or gateway in front of it.